**Restricting file and network access for Bash commands**

Shell commands that an agent runs can touch files and reach the network. An operator who wants to limit both for the Bash commands Claude Code executes can have those commands run inside a sandboxed environment, where access to the filesystem and to the network is restricted. Claude Code includes this capability as a built-in security feature named sandbox mode.